**Questions and answers: building agents on Claude Models on Google Cloud (Google managed)**

*What is this offering?*
It is Claude as operated by Google within Google Cloud's Agent Platform.

*Which tools can an agent use there?*
Tool use is supported. The tools include the web search tool, memory tool, text editor tool, bash tool, computer use tool and browser use tool.

*What else works besides tools?*
Requests follow the Messages API. Thinking, prompt caching, structured outputs and citations are all supported.

*Do any supported features have caveats?*
Two do. Resumable Messages is available as a beta, and fast mode applies only to the models that support it. For any other feature, Anthropic's page for that feature shows whether this offering supports it.

*Which ID do I pass for a recent Opus model?*
Use the undated form that all Claude 4.6 and later models share. Claude Opus 5.6, 5.5 and 5 are `claude-opus-5-6`, `claude-opus-5-5` and `claude-opus-5`. Claude Opus 4.8, 4.7 and 4.6 are `claude-opus-4-8`, `claude-opus-4-7` and `claude-opus-4-6`. Calls to Claude Opus 5.6 return a 403 error unless the project has data sharing turned on or zero data retention approved for that model.

*My agent code targets an older model. Can the update be automated?*
Claude Code can migrate a project's code to a newer model. Give it this command:

```text
/claude-api migrate this project to the latest Claude Opus model
```